**The privilege waiver scan in `demand-draft`**

The privilege waiver scan is item 5 of the pre-draft gate, the checklist that the `demand-draft` skill runs before writing a demand letter. The skill belongs to the litigation-legal plugin in Anthropic's claude-for-legal repository. The scan poses a yes-or-no question: "Will any sentence in the draft reveal the substance of our internal legal analysis (not just the conclusion)?" If the answer is yes, the sentence must be rephrased before drafting begins.